**Q: How can my error handler tell "slow down" from "tier's monthly spend cap reached" on the Claude Messages API?**

Check `error.details.error_code`. Both cases return HTTP 429 with type `rate_limit_error`, but on the Messages API a response caused by your tier's monthly spend cap sets that field to `enforced_spend_limit_reached`:

```json
{
  "type": "error",
  "error": {
    "type": "rate_limit_error",
    "message": "You have reached your API usage limits: your organization has crossed its monthly API usage threshold, set based on your organization's API tier. You will regain access on 2026-09-01 at 00:00 UTC.",
    "details": { "error_code": "enforced_spend_limit_reached" }
  },
  "request_id": "req_018EeWyXxfu5pfWkrYcMdjWG"
}
```

The message opens with "You have reached your API usage limits" and gives the date and time that access resumes. When your handler sees this code, have it stop retrying and alert someone, because retries fail until access is restored.